# Worked example: `path_prefix` and `depth` in `anthropic_beta_memories`

The `anthropic_beta_memories` data source of the Anthropic Terraform provider (public beta) lists the memories in a memory store. Each memory has a hierarchical `path` that begins with `/`, is case-sensitive, is unique within its store and is at most 1,024 bytes long. Suppose a store holds three memories:

- `/notes/todo.md`
- `/notes-archive/todo.md`
- `/projects/foo/notes.md`

**No prefix.** With `path_prefix` omitted, the whole store is listed, and all three memories come back.

**Prefix `/notes/`.** Only `/notes/todo.md` is returned. A prefix matches whole path segments, so `/notes-archive/todo.md` is excluded even though it starts with the same letters. The trailing `/` is mandatory in every prefix.

**Prefix `/projects/` at the default depth.** The `depth` argument controls how far below the prefix the listing goes. Its default, `0`, includes every memory under the prefix, so `/projects/foo/notes.md` appears as an item whose `type` is "memory".

**Prefix `/projects/` with `depth = 1`.**

```hcl
data "anthropic_beta_memories" "projects" {
  memory_store_id = "memstore_..."
  path_prefix     = "/projects/"
  depth           = 1
}
```

Now only direct children are listed. Since `/projects/foo/notes.md` lies deeper than that, it is grouped into an item whose `type` is "memory_prefix". Those two values, "memory" and "memory_prefix", are the only ones `type` takes.

One warning applies to every prefix in these cases: the `path_prefix` value appears in request URLs, so it should not contain secrets or personally identifiable information.